If a request for one person's scheduled deployments on self-hosted Claude Managed Agents returns everybody's, check the betas: `managed-agents-2026-04-01` and `self-hosted-2026-12-01` both have to be sent for the filter to apply. The filter itself is the person's percent-encoded subject from the identity provider, passed in `created_by_ids[]`. When someone who is leaving also held the server API key, review what was scheduled with that key by passing `server` as the subject.